Organization policy can start blocking an MCP server partway through a running Claude Code session. If the user then opens `/mcp` and either switches the server back on or chooses **Reconnect**, Claude Code evaluates the server against policy once more and reports `MCP server <name> is blocked by enterprise managed policy`, with the server's name in place of `<name>`.